**The `sshTransport` setting in Claude Desktop**

`sshTransport` makes Claude Desktop use one SSH client for every host in SSH remote sessions. It requires Claude Desktop 1.52386.0 or later. The values work as follows:

* Unset or `auto`: the platform's default client connects.
* `system-openssh`: the device's OpenSSH client connects.
* `builtin`: the app's built-in SSH client connects.

Any other value, such as a misspelling, selects the built-in client.